# The Last Two Months of an MCP Release Cycle

SEP-3398 (Release Cycle Updates) is a Specification Enhancement Proposal for the Model Context Protocol (MCP) process, created 2026-09-17 and accepted 2026-10-14. It places four milestones in the two months before a specification release.

**Two months out: next-cycle planning.** While the current release is still stabilizing, planning opens for the release after it, which is then 8 months away. That planning closes on the current release day, and the next cycle's Core Maintainer review window opens on the same day. Each cycle has a primary and a secondary release manager. During the overlap the current secondary doubles as primary for the following cycle, helping to stabilize one release while leading planning for the next with the incoming secondary. Accountability for the current release stays with the outgoing primary until it is published.

**One and a half months out: SDK beta.** SDKs ranked Tier 1 under the SDK tiering policy publish betas that support the frozen specification scope. Client and server developers then have half a month to report issues before hard freeze. Each beta's release notes name the target specification release, the functionality available, known gaps, and where feedback goes.

**One month out: hard freeze.** From here, any change to the frozen specification needs approval by a full Core Maintainer vote. The only eligible changes address critical security vulnerabilities or release-blocking defects in correctness or interoperability. New features and discretionary redesign are ineligible and must not be put to a vote.

**Release.** Tier 1 SDKs ship stable support before the specification itself is published. Release day brings the dated specification, release notes, implementation and migration guidance, and the SDK readiness summary. Protocol versions continue to use their date-based format.